Before any event-driven listener script in the TypeScript email-agent demo (anthropics/claude-agent-sdk-demos) can react to an email, its file has to be read from `agent/custom_scripts/listeners` and registered with the `ListenersManager`. The manager does this in `loadAllListeners()`, which picks up `.ts` files whose names do not start with `_` and skips listeners that are not enabled. In the demo's Listeners specification, the email sync class triggers that load with this line:

```typescript
await this.listenersManager.loadAllListeners();
```

The place where the line appears is `EmailSyncService.initialize()`.